**`left_mouse_down` and `left_mouse_up`**

`left_mouse_down` and `left_mouse_up` are two actions in the computer toolset of the Claude API's beta Messages reference. The first, with input type `BetaComputerLeftMouseDownInput`, presses the left mouse button at the current cursor position and holds it. The second, with input type `BetaComputerLeftMouseUpInput`, releases the left mouse button. Neither input object lists any fields in the reference.

```json
{
  "type": "tool_use",
  "id": "call_1",
  "input": {},
  "name": "left_mouse_down",
  "toolset_name": "computer"
}
```